**Payload for rejecting a subagent's tool call?**

*Claude Managed Agents, Python SDK. Reviewer clicked "no". What do I send?*

Send a `user.tool_confirmation` event to the session. Its `tool_use_id` is the id of the paused tool-use event, and its `result` is `"deny"` (or `"allow"` to let the call proceed):

```python
client.beta.sessions.events.send(
    session.id,
    events=[{
        "type": "user.tool_confirmation",
        "tool_use_id": event.id,
        "result": "deny",
    }],
)
```

The request you received came with a `session_thread_id` naming the subagent's thread, but you leave that out of the answer. The server uses `tool_use_id` to find the thread that is waiting. The SDK sets the `managed-agents-2026-04-01` beta header on `client.beta.sessions.*` calls automatically, and multiagent sessions need no additional header.